A developer at a bike rental company has a hand-made loop: call Claude, look for tool calls, run them, send the results back, repeat. He wants to replace it and needs to know which settings survive the move.

The beta tool runner in the Anthropic TypeScript SDK handles that loop. `toolRunner(params)` returns a `BetaToolRunner` and takes all standard message parameters except `compaction`, which can't be set because every request in the loop would compact again. It adds three parameters: `tools: Array<BetaToolUnion | BetaRunnableTool>`, the array of tools; `max_iterations?: number`, a cap on tool execution iterations; and `thread?: false`, which sends the whole history with every request. Here `anthropic` is the client and `availabilityTool` is his own tool.

```ts
const runner = anthropic.beta.messages.toolRunner({
  model: 'claude-sonnet-5-6',
  max_tokens: 1000,
  messages: [{ role: 'user', content: 'Which bikes are free on Saturday?' }],
  tools: [availabilityTool],
  max_iterations: 10,
});
```